**Half my keys show no workspace. Can the Admin API be more precise?**

*I'm grouping our Anthropic API keys by workspace for a cleanup. With `anthropic-version: 2023-06-01`, a big pile comes back with `workspace_id: null` and I can't tell them apart.*

On `2023-06-01`, that `null` covers two different cases: a key in the Default Workspace and an all-workspaces key. API version `2026-10-21` separates them. Responses from listing, retrieving or updating API keys carry `scope` in place of `workspace_id`, and `scope.workspace_id` is the real ID of the key's workspace, including the Default Workspace. All-workspaces keys get an organization-type scope with no workspace ID.

Because the values change along with the name, rewrite any null check instead of renaming the field. The old `workspace_id` is absent on the newer version, and no error reports that.